**Custom headers missing from Claude Desktop's inference requests**

Wei maintains the gateway through which his company's Claude Desktop installs send model requests. The gateway sorts traffic by an extra header that names the department, and since October 2026 that header has been absent.

The cause is an old key name in the managed configuration. Claude Desktop v1.40609.0 (2026-08-27) deprecated `inferenceGatewayHeaders` in favor of `inferenceCustomHeaders`. The old key was accepted until October 7, 2026, 12:00 PM Pacific Time. After that cut-off, a configuration that relies on it sends no custom inference headers.

Wei renames the key and writes the value as a JSON object:

```json
"inferenceCustomHeaders": {"X-Department": "finance"}
```

The object form matters, because the same release also deprecated string and list values for `inferenceCustomHeaders`, and those are rejected as malformed after the cut-off.